**"unexpected tool_use_id" and no matching call in my request**

*Async tools, Claude Messages API. 400: "unexpected `tool_use_id` found in `tool_result` blocks". No `tool_use` block in my `messages` has that `id`. What should I check?*

The error means that the result isn't a call's first result and that no async call in `messages` has its `tool_use_id`. Start with the ID itself: if it's wrong, correct it.

If the ID is right and you're using a message thread, the thread may contain the call even though your request doesn't. In that case, the late result (a result that follows an earlier one for the same call) must come before any text in the continue request's first message. A remaining possibility is that the messages holding the call were removed.